To give an entire Team or Enterprise organization one place for chat and Cowork, an Owner or Primary Owner goes to Organization settings > Capabilities and turns on "Chat and Cowork unified (beta)". The step is needed because the default state is off. The feature this setting enables is unified Claude, which Anthropic announced as a public beta on October 8, 2026.